**A returned string is not proof of a finished answer**

A caller may receive text from a Python continuation loop on the Claude Messages API and assume it is whole. The loop's single stop-reason check shows why that is unsafe:

```python
if response.stop_reason != "max_tokens":
    break
```

A `refusal` or `model_context_window_exceeded` ends the loop just as `end_turn` does. Exhausting `max_attempts` (default 3) likewise hands back whatever was joined together up to then. Text can also be lost if the request turns on Resumable Messages, a beta feature. The sample function with this behavior is `get_complete_response(client, prompt, max_attempts=3)`.